How many beta headers does one agent product need? The developer of a wholesale-bakery ordering assistant, built on Claude Managed Agents (Anthropic's fully managed agent harness, launched in beta), is adding remembered customer habits, several cooperating agents and a periodic cleanup of the remembered notes. She assumes each addition brings its own header.

Two headers were enough. The standard `managed-agents-2026-04-01` header covered memory, which entered beta on April 23, 2026. It also covered multiagent orchestration and Outcomes, both in beta from May 6, 2026.

The cleanup feature was the exception. Dreams, which read a memory store and past session transcripts and produce a reorganized memory store, arrived on May 6, 2026 as a research preview. Dream endpoints were gated by a separate header, `dreaming-2026-04-21`, and trying them meant requesting access at https://claude.com/form/claude-managed-agents.